`claudeAiImport.allowedOrganizationUuids` was added for third-party deployments in Claude Desktop v2.26454.0 (2026-10-06). It listed the Claude.ai organizations that users may import chat history from. When the key was set, users could import only by signing in to Claude.ai, and only from an organization on the list. Setting it also turned off importing from a file.